**Q: Autonomous Coding Agent Demo, claude-quickstarts. Command to launch it, and a way to keep a test run short?**

With the prerequisites installed (the latest Claude Code and Claude Agent SDK, plus `ANTHROPIC_API_KEY` set), run the entry script and give it a directory for the project:

```bash
python autonomous_agent_demo.py --project-dir ./my_project
```

For testing, add `--max-iterations` to limit how many iterations the agent runs. The README's example caps the run at three:

```bash
python autonomous_agent_demo.py --project-dir ./my_project --max-iterations 3
```

The cap matters because the number of iterations is unlimited by default, and the README of Anthropic's demo warns that it takes a long time to run.